After hand-editing her Claude Code preferences, a technical writer named Beatriz left a typo somewhere in the file. The next time she chose a model with `/model <name>`, the notice said "couldn't save it as your default", and the reason after the path was `isn't valid JSON`.

Claude Code stores the default model in the user settings file, `~/.claude/settings.json`. This reason means that the file on disk doesn't parse. Claude Code leaves such a file untouched, because saving would overwrite content it can't read back, so her edits remain as she left them. The current session uses the model she picked, while the default for new sessions hasn't changed.

Beatriz needs to open `~/.claude/settings.json`, correct the syntax error, and then switch models again so that Claude Code can save the choice.